Halfway through a training afternoon, a product manager named Tom loses the handout and worries that his coding agent needs exact phrases. In Anthropic's "Ship Your First Managed Agent" workshop (repository anthropics/cwc-workshops), it does not. People type requests in their own words, so the workshop's `AGENTS.md` tells the coding agent: "Match the intent, not the wording."

The examples it gives:

- "get the agent online" or "start" means Part 1.
- "give it a team of investigators" or "add multiagent" means Part 2.
- "give it memory" means Part 3.
- "let it write a postmortem PDF" means Part 4.
- "next" means the lowest-numbered part that is still a stub, that is, still unimplemented placeholder code.

If Tom has finished Parts 1 and 2, typing "next" gets him Part 3.